**Debugging an error that fired before the automation connected**

Imagine a page that threw a script error and made a failing request, and only afterward did your automation attach to its tab. Asking Claude to investigate won't surface either event, because nothing from before attachment is reported. Even later events appear only if your automation can capture them. These are the bounds of `read_console` and `read_network` in the browser use tool, `browser_toolset_20260801`.